Growth, two margins and capital spending are the starting points for telling the Bull, Base and Bear cases apart in an initiating-coverage model. Growth is measured as the compound annual growth rate of revenue over 2025-2029. The margins are gross margin and EBITDA margin, both for the 2029 estimate year. Capital spending is expressed as a percentage of revenue. Other key assumptions can be added below these. They are the rows of the scenario assumptions table template in the initiating-coverage skill, from the equity-research plugin of Anthropic's anthropics/financial-services repository.